`subject_types_supported` and `id_token_signing_alg_values_supported` overstate what one app receives from signing in with Claude (beta), because each discovery field lists two values and only one applies to a given app.

| Field | Listed | What your app gets |
| --- | --- | --- |
| `id_token_signing_alg_values_supported` | `ES256`, `RS256` | One of the two |
| `subject_types_supported` | `public`, `pairwise` | Always a pairwise `sub` |

For the algorithm, an app's ID tokens use ES256 unless the app is switched to RS256 in the Claude Console.